**The `*` wildcard in Bash permission rules**

The `*` character acts as a wildcard in Claude Code's Bash tool permission rules, and it can stand at any position in a rule. Wildcard pattern matching of this kind was added in version 2.1.0, released on January 7, 2026. These examples place the wildcard at the end, at the start and in the middle:

```
Bash(npm *)
Bash(* install)
Bash(git * main)
```